**Q: I thought the Claude Agent SDK only ran the hooks I pass in code. Then I set `settingSources` and some shell command hooks stopped running. What happened?**

Callbacks passed in code aren't the only hooks in play. With default `query()` options, the Claude Agent SDK also loads shell command hooks from settings files, which is where yours were coming from. Once you set `settingSources` in TypeScript, or `setting_sources` in Python, you keep those hooks only by including the source that contains them. Work out which settings file defines the shell command hooks you want, and add its source to your `settingSources` value so that the SDK loads them again.